**What exactly is the "Me" thing in Common Room, and why would an AI assistant need it?**

In Common Room, the `Me` object represents the currently authenticated user, meaning the person who is logged in. According to the `Me` context guide in the partner-built Common Room plugin, part of Anthropic's knowledge-work-plugins repository, fetching it at the start of a session gives the LLM context for two jobs. The first is personalizing outputs so they fit the person asking. The second is scoping queries correctly, so a request is answered against the right slice of data. The plugin connects Claude to Common Room's MCP server, and `Me` is how the model learns whose session it is working in.